# How to write skills and agents the `/plugin-dev:create-plugin` way

These steps follow Phases 5 and 6 of `/plugin-dev:create-plugin`, the plugin-creation command in the plugin-dev plugin for Claude Code. In a plugin, skills hold specialized knowledge or user-initiated actions, and agents handle autonomous tasks.

**To build a skill**

1. Collect concrete usage examples from the user, or reuse those from the Phase 3 design questions.
2. Plan the resources: `scripts/`, `references/` and `examples/`.
3. Create the directory `skills/<skill-name>/`.
4. Write SKILL.md. Put the description in the third person with specific trigger phrases, keep the body lean at 1,500-2,000 words in imperative form, and point to the supporting files.
5. If the skill is user-invoked, meaning it acts as a slash command, include `description`, `argument-hint` and `allowed-tools` in the frontmatter. Address the instructions to Claude; the command's wording is "FOR Claude (not TO user)".
6. Validate the skill with the skill-reviewer agent.

**To build an agent**

1. Describe what the agent should do to the agent-creator agent.
2. Take the three items that agent-creator generates: an identifier, a whenToUse with examples, and a systemPrompt.
3. Create the agent's markdown file with frontmatter and the system prompt.
4. Add an appropriate model, color and tools.
5. Run the validate-agent.sh script on it.

**To check both in Phase 6**

Have skill-reviewer examine each skill for description quality, writing style and progressive disclosure (a lean core with detail in references and examples), then apply its recommendations. For each agent, confirm that the `<example>` blocks are clear and the triggering conditions specific, and run validate-agent.sh on the agent files. The same phase checks hooks, if there are any, with validate-hook-schema.sh and test-hook.sh.